**Trash folder or undo for Claude Files API deletes?**

There is no way back: a deleted file cannot be recovered. Shortly after you call `DELETE /v1/files/{file_id}`, the file becomes inaccessible through the API. One caveat is that it may persist in Messages API calls that are active at the time, along with their associated tool uses. Files that users delete are deleted in accordance with Anthropic's data retention policy. If you need the content again, upload your own copy as a new file and use the `file_id` that the new upload returns.